**Things (AppleScript)**, the Claude Desktop Extension that connects Claude Desktop to the Things personal task manager, provides 21 tools. Two of them are creation tools: `add_todo` and `add_project`. Two more are update tools: `update_todo` and `update_project`. Both pairs follow the same pattern, with one tool named for to-dos and the other named for projects.